Most exercises from a coding-bootcamp solution generator pass their unit tests at either reasoning depth, but the recursion problems pass only at the deeper one. Paying the higher price for everything feels wasteful to the developer.

This is a mixed curve in a Claude API effort sweep over `output_config.effort`, and the tasks that flipped are candidates for two levers. The first needs a usable failure signal, which his tests supply: run everything at low effort and re-run only failures at a higher level, pricing in the checker and the doubled wall-clock time on failures. The second varies effort per user turn, raising it only for turns that need it, using the per-message form, which keeps the cached prefix where it is accepted. Something must decide which turns are hard, such as a known task type or a classifier. He validates either lever on his eval.